**Q: I've just become assistant secretary and I'm still learning what goes at the top of board minutes. What does Anthropic's corporate-legal board-minutes skill put in the opening and the attendee list?**

In the standard structure of that claude-for-legal skill, the opening records four things: the chair who called the meeting to order and the time, whether proper notice was given or waived, the quorum, and the secretary's name. Quorum is written as N of M directors present. If notice was waived, the waiver is attached as an exhibit where applicable.

Attendees follow in three groups: directors present, directors absent (if any), and "Also present." That third group covers management, outside counsel and guests, each listed with a role. The skill treats this layout as something to adapt to your company's house format.